**Q: I assumed Claude could only see the Slack channels we add it to. A coworker says it can search others too. Who's right, and where's the off switch?**

Your coworker is right. Claude Tag, the Claude app that works in Slack, can search every public channel in a connected workspace by keyword, including public channels it hasn't been added to. There is no off switch: no admin setting turns this search off. What an Owner of your Claude organization can do is limit the search to channels Claude is in. Private channels work differently, since Claude never searches them and reads one only after someone in that channel invites it.